**The Railway plugin for Claude Code: design and scope**

Railway is a platform on which apps, databases and infrastructure are deployed. The Railway plugin, listed on the Claude plugin marketplace, lets a developer work with that platform from inside Claude Code. It supplies Railway agent skills together with a hosted MCP (Model Context Protocol) server, and these are used for deploying, configuring, monitoring and troubleshooting apps and infrastructure on Railway.

The marketplace listing describes the plugin as a comprehensive skill for the full Railway lifecycle. By the listing's account, that lifecycle starts with creating projects and provisioning databases, and it continues through deploying code, configuring environments and debugging production issues.

Two interfaces carry out the work, in an order of preference. The plugin is CLI-first: it runs the `railway` command-line interface and has it produce JSON output, which it uses for reliable automation. Railway's GraphQL API is the fallback, reserved for advanced operations.

The plugin's reference material is divided into five modules:

1. Project and service setup.
2. Code deployment, with build log streaming.
3. Environment and variable configuration, including template syntax.
4. Operational monitoring, with metrics and log queries.
5. Direct access to Railway's API and documentation.

The first four modules follow the lifecycle roughly in sequence, from an initial project to a running service under observation. The fifth is different in kind, since it gives access to Railway's API and documentation and does not describe one stage of the work.